# Restraint and Self-Critique in the frontend-design Skill

The frontend-design skill, part of the Frontend Design plugin in Anthropic's claude-plugins-official GitHub repository, casts Claude as the design lead at a studio known for distinctive work. It asks for opinionated choices, and it also limits where those choices go. The governing instruction is "Spend your boldness in one place." One element should be the memorable thing. Everything around that element stays quiet and disciplined, and any decoration that does not serve the brief is cut. The brief is the client's description of what is to be designed.

To illustrate this kind of editing, the skill borrows advice it attributes to Chanel: before leaving the house, take a look in the mirror and remove one accessory. Applied to an interface, the advice means looking over the design once more and taking something away.

Looking in the mirror has a practical counterpart. The skill tells Claude to critique its own work while it builds, and to take screenshots for review if the environment supports that. Its stated reason is that "a picture is worth 1000 tokens." The screenshot step is conditional on the environment, whereas the instruction to critique is not.

A further habit reaches past the current pass. Human creatives, the skill observes, have memory and always try to do something new. It therefore suggests that Claude quickly jot down notes about what it has tried, provided it has a space to keep them, because those notes can help in future passes.